It is Saturday, and a backend developer is staring at an odd deployment that the logs simply do not explain. She wonders what an automated monitor would do when it hits the same dead end.

One example comes from Carvana, the online car retailer, in Anthropic's case study. Carvana's customer verification team had connected Claude Tag, Anthropic's agent in Slack, to the channel where its software releases and errors land. One weekend, a strange deployment came through that the existing logs could not explain. Rather than give up, Claude Tag opened a pull request, a proposed code change, to add better logging. The case study describes this as Claude Tag improving the system it was watching.